Deciding whether a paused tool call may proceed in Claude Managed Agents is the application's job: it consults a person or runs its own rule, and it denies the call when no one is supervising the run. Allowing every paused call is never the right answer. The verdict travels back as a session event that references the paused event's ID. In the PHP SDK (1.0.0+, beta), that event is built by `ManagedAgentsUserToolConfirmationEventParams` from `Anthropic\Beta\Sessions\Events`.

```php
use Anthropic\Beta\Sessions\Events\ManagedAgentsUserToolConfirmationEventParams;

// unattended run
$answer = ManagedAgentsUserToolConfirmationEventParams::with(result: 'deny', toolUseID: $event->id);
$client->beta->sessions->events->send($session->id, events: [$answer]);
```